# Briefing: What the Regulatory Counsel Plugin Can and Cannot See

**Subject:** watchlist scope and feed coverage in `regulatory-legal`, the Regulatory Counsel plugin in Anthropic's claude-for-legal GitHub repository.

**The watchlist sets the boundary.** The watchlist is the list of regulators the plugin monitors, built in Part 1 of `/regulatory-legal:cold-start-interview`, a step budgeted at 2-3 minutes. Both the `/regulatory-legal:reg-feed-watcher` skill and the `reg-change-monitor` agent draw on it, and the feed pulls from no regulator outside it. A development from an unlisted regulator remains invisible to the plugin until the user pastes it in with `/regulatory-legal:policy-diff`.

**Being listed does not guarantee an automatic feed.** Coverage comes in three tiers:

- *Structured feeds:* US federal agencies through the Federal Register API, plus the SEC, the FTC and the CFPB.
- *No automatic feed:* state regulators and EU data protection authorities (DPAs), which depend on RSS URLs that the user supplies or on manual entry.
- *Other non-US regulators:* those outside the EU DPA table need manual entry or feeds provided by the user.

**How the list is gathered.** The interview first asks whether the user already keeps a watchlist, a regulatory-tracking spreadsheet or a prior gap-analysis memo. If the user pastes one or shares its file path, the skill has Claude pull the regulators and the materiality criteria from it so nothing must be listed twice. A user who says "no" gets the questions one at a time: which regulators, why each one, and whether any are going unwatched that maybe should be watched.

**Practical consequence.** A team that follows state or non-US regulators has to name them on the watchlist and also supply feeds or enter developments by hand.